An extra call to Claude, and the added latency it can bring, is what a support chatbot pays for having a customer's opening query routed before it is answered. The trade makes sense to consider when the Claude chatbot's tasks are incredibly varied, so that the first message could lead in many directions. The component that performs this routing of the initial query is a separate intent classifier.